**Troubleshooting: a Claude Managed Agents session is idle and waiting on you (Go SDK, beta)**

**Symptom.** A Go program streaming session events receives `anthropic.BetaManagedAgentsSessionStatusIdleEvent` with `event.StopReason.Type` equal to `"requires_action"`, and the task is unfinished.

**Meaning.** That stop reason says the session is waiting on your code, so the loop has to keep streaming. One thing it can be waiting for is a decision on a paused tool call. A call pauses under the `always_ask` permission, and under `auto` when no determination was reached.

**Check 1: does the loop detect the pause?** The signal is a field on the union value returned by `stream.Current()`, so it can be tested before any type switch. Compare `EvaluatedPermission` with `anthropic.BetaManagedAgentsAgentEvaluatedPermissionAsk`.

**Check 2: does it answer?** The reply is a tool confirmation event sent with `client.Beta.Sessions.Events.Send`. `ToolUseID` must be the ID of the event that evaluated to `ask`.

```go
current := stream.Current()
if current.EvaluatedPermission == anthropic.BetaManagedAgentsAgentEvaluatedPermissionAsk {
    if _, err := client.Beta.Sessions.Events.Send(ctx, session.ID, anthropic.BetaSessionEventSendParams{
        Events: []anthropic.BetaManagedAgentsEventParamsUnion{{
            OfUserToolConfirmation: &anthropic.BetaManagedAgentsUserToolConfirmationEventParams{
                ToolUseID: current.ID,
                Result:    result,
            },
        }},
    }); err != nil {
        panic(err)
    }
}
```

The variable `result` holds your decision. Its two values are `anthropic.BetaManagedAgentsUserToolConfirmationEventParamsResultAllow` and `anthropic.BetaManagedAgentsUserToolConfirmationEventParamsResultDeny`.

**Check 3: does it leave too early?** A loop that exits on every idle event stops reading while the work is still pending. Exit on idle only when `event.StopReason.Type != "requires_action"`.